**Q: `read_only` or `read_write` when attaching a memory store in Claude Managed Agents?**

Choose `read_only` if the agent sees any untrusted input, unless it must write to the store. Untrusted input means text that someone outside your team can write, such as webpages, emails, tickets, uploads or relayed end-user messages.

You have to make that choice yourself, because the default in Claude Managed Agents (beta) is `read_write`. The risk lies in what happens afterward: later sessions read text saved in a memory store as trusted memory. If an email leads the agent to save an outsider's instructions, a future session will treat them as trusted. An agent that only consults the store has no need for write access.